Seeing hook activity as spans in a Claude Code trace is a debugging step, not a production setting, because the mode behind it exports a high volume of data and adds content attributes outside the stable span schema. That mode, detailed beta tracing, turns on with `ENABLE_BETA_TRACING_DETAILED=1` plus `BETA_TRACING_ENDPOINT`, which together also change where logs and traces are sent. The variables work from the shell, user settings or managed settings, never from project or local settings. Allowlisting of the organization is needed for interactive CLI sessions but not for Agent SDK or `-p` runs. The resulting OpenTelemetry span is `claude_code.hook`.